A smart-home assistant on Claude Haiku 5.5 starts each chat with lighting controls only. When the household's thermostat MCP server connects a few turns later, the code merges the new functions into the request's tool definitions, and it deletes them again when the server drops.

Both moves change `tools` partway through the conversation. Claude Haiku 5.5 has preserved thinking, and its prefix check fails if `tools` changed after Claude produced a thinking block; all existing thinking becomes invalid. On this model the failure might or might not return a 400 error. Adding a tool, removing one, rewording one, and gaining tools when an MCP server connects all count as changes.

The fix is to stop changing `tools`. Build it once per conversation, send that copy every time, and add or remove tools in a system message, a `role: "system"` entry in `messages`.